**The yardstick in the Claude API cost cookbook**

"Cookbook: cost optimization on the Claude API" keeps score in cost per task. It takes a working agent, applies cost levers to it, and displays the cost per task after each step. This choice of measure is in line with Anthropic's advice for comparing models, which is to look at cost per completed task and not at the per-token price. The cookbook is at platform.claude.com/cookbook/cost-optimization-cost-optimization.